# Decision guide: is a Claude Code cloud session error yours to fix or your organization's?

Claude Code cloud sessions run on cloud infrastructure and depend on both your local setup and your organization's settings. Match the message to see who acts.

**An Owner or admin acts**

- `Remote Control may not be available for this organization`, seen with `claude --teleport`: cloud sessions have not been enabled for the organization by an Owner.
- `Cloud sessions are disabled by your organization's policy. Contact your organization admin to enable them.`, seen with `claude --cloud <session-id>`: the `allow_remote_sessions` policy is turned off. If the message names a credential the session is using instead, it concerns the claude.ai login that cloud sessions use.

**You act**

- `Cloud sessions aren't available with <provider>.`: your Claude Code configuration points at a third-party provider, shown under your configuration's label, such as `Amazon Bedrock` or `Google Vertex AI`. Remove that configuration (unsetting `CLAUDE_CODE_USE_BEDROCK` is one example) and run `claude auth login` with an Anthropic account.
- `Couldn't verify your organization's policy for cloud sessions. Check your network connection and try again.`: the policy is still loading, and Claude Code declines to send rather than assume permission. Check the network, then retry.

**It depends on the stated cause**

- `Cloud sessions aren't available:` plus a cause: loading the policy failed. Act on whatever the rest of the message names.

**An organization setting that you can work around**

- `Your organization doesn’t allow this upload`: `/big-bets`, the command that has Claude find and rank high-value jobs, needed to upload your repository while **Allow self-hosted environments** is on. Push the repository to github.com and install the Claude GitHub App on it, and the upload is avoided.